Before signing with any AI vendor, a procurement manager wants to know how a big buyer actually compared the options. L'Oréal selected Claude through testing across its own use cases. For conversational analytics, where employees ask data questions in natural language, it conducted extensive hands-on testing to validate Claude's performance. It also relied on automated evaluation, including "LLM as a judge," in which a language model assesses outputs. Thomas Menard, Head of Agentic Platform and LAB at L'Oréal, described the result: "Our auto evaluation capabilities, such as LLM as a judge, have proven many times the superiority of Claude models for a various number of use cases, particularly for the most complex ones." That is L'Oréal's finding on L'Oréal's use cases. For driving sub-agents, Menard named Claude 3.7, then 4 and then 4.5 Sonnet.